**A removal that fails although the plugin is installed**

Tomás, a technical writer who works in a docs repository, knows the formatter plugin is active in his project. He types a removal command in his shell, and Claude Code reports a failure:

```bash
claude plugin uninstall formatter@my-marketplace
```

`claude plugin uninstall` works on one scope at a time, `user`, `project` or `local`, and it picks `user` when `--scope` is missing. If the plugin isn't installed at the targeted scope, the command prints a line beginning `Failed to uninstall plugin "formatter@my-marketplace":` and exits `1`. For another plugin, the line carries that plugin's ID.

In Tomás's case the plugin was installed at project scope, so he names that scope:

```bash
claude plugin uninstall formatter@my-marketplace --scope project
```